`@anthropic-ai/sdk` and `@modelcontextprotocol/sdk` are the two npm packages to install for client-side MCP helpers in TypeScript. The first is the Anthropic SDK, and the second is the SDK for Model Context Protocol (MCP). The helpers convert between MCP types and Claude API types when an application manages its own MCP client connection. One command adds both packages:

```bash
npm install @anthropic-ai/sdk @modelcontextprotocol/sdk
```